**Q: I came across Affinity in the Claude marketplace. What is it for?**

The Affinity listing in the Claude marketplace, at claude.com/marketplace/plugins/affinity, offers a plugin that brings a firm's Affinity data into Claude. Its tagline is "Search, update, and prep deals without switching tabs." The three verbs match the uses the listing describes: searching contacts, companies and deals, updating records as deals progress, and preparing for meetings from the user's actual notes and interaction history. The page has an "Add to Claude" link and names the 24 tools that the plugin provides.